**Streaming in a Claude customer support chatbot**

A support chatbot built on the Claude API sometimes has to produce long answers. Without streaming, the customer sees nothing until the last word has been generated. Streaming means delivering the answer progressively, in chunks of text, while it is still being produced. The customer starts reading early, so the perceived response time drops. For potentially lengthy responses, this can improve both user engagement and satisfaction.

An implementation has four parts. First, the application uses the Anthropic Streaming API to obtain the response as a stream. Second, the front end is set up to handle text that arrives in chunks. Third, each chunk is displayed as soon as it comes in, which gives the effect of someone typing in real time. Fourth, some mechanism saves the full response.

The fourth part covers a case that the first three do not. A customer may navigate away from the chat and return later. Because the complete answer was saved, the customer can still view it on returning.

Streaming also bears on which model a team can pick. Base latency is the processing time that a model inherently needs, and some more advanced models have higher base latencies. In some cases, streaming makes such a model usable in a support chat, because showing the text progressively softens the effect of the longer processing time. The condition matters: this holds in some cases, and it works by changing how the wait feels to the customer.